Who actually loads the page when Claude asks for a `navigate` call? With the browser use tool on Claude Platform, the developer's application does. Every member tool call, whether it opens a URL, clicks, or takes a screenshot, is carried out by the application's own browser automation, and nothing runs at Anthropic. The piece of the application that operates the browser and turns each call into a tool result is known as the executor.